A reading specialist listens to a third grader read a passage. The boy gets the words right, but laboriously, and afterward he remembers little of it. The English language arts (ELA) reference of Anthropic's `k12-lesson-differentiation` skill takes this as the default below-level profile for grades 3–5 and calls it a fluency ceiling: adequate decoding accuracy but low automaticity. According to the reference, low automaticity taxes working memory and degrades comprehension. When Claude differentiates a lesson in this grade band, the skill has it prioritize fluency-supporting structures, namely read-aloud permission, partner reading and echo reading. These are used alongside comprehension scaffolds, so the below-level version of the lesson includes both kinds of support.